**Shortest Python smoke test for Claude from a federated Kubernetes pod? I assume I have to open the token file and hand it to the client.**

No file handling is needed. In a pod configured for Workload Identity Federation (WIF), where the projected service account token is exchanged for Claude API access, the Anthropic Python SDK takes its federation settings from the environment. Construct the client with no arguments:

```python
import anthropic

client = anthropic.Anthropic()

message = client.messages.create(
    model="claude-opus-5-6",
    max_tokens=1024,
    messages=[{"role": "user", "content": "Hello, Claude"}],
)
print(next(block.text for block in message.content if block.type == "text"))
```

The final line prints the first text block of the response from `claude-opus-5-6`. The empty constructor relies on the pod spec setting `ANTHROPIC_IDENTITY_TOKEN_FILE`, `ANTHROPIC_FEDERATION_RULE_ID`, `ANTHROPIC_ORGANIZATION_ID`, `ANTHROPIC_SERVICE_ACCOUNT_ID`, and `ANTHROPIC_WORKSPACE_ID`.